When a project moves its Claude API workload to a different model, the discount it gets on cached input may change as well. Tokens served from the prompt cache always cost a small share of base input, yet the size of that share is set per model, and no single percentage holds across the lineup. Any forecast therefore has to be redone with the new model's figure from the Pricing page. The value to look up is that model's cache-read rate.